**Q: Huge PR. I want every file reviewed but only one list to read at the end. Possible in Claude Code?**

Yes, with a dynamic workflow, which is a script Claude writes to coordinate many subagents. The review shape has two stages. One reviewer runs for each changed file, and then all of their findings go to a single agent that ranks them and removes duplicates. Request it like this:

```text
use a workflow to review every file changed in this PR for correctness issues, then merge the per-file findings into one ranked summary
```

The per-file results stay in the script's variables rather than in Claude's context, and you get one ranked summary. If you are on the Pro plan, turn on the Dynamic workflows row in `/config` first.